**Can I drop some thinking blocks from history? Which ones are safe?**

On Claude models with preserved thinking, such as Claude Fable 5.1, you may leave out the oldest thinking blocks, the newest, or the entire set. Blocks in the middle can't be omitted. Each block records which block it was produced after, so a gap invalidates the ones that follow.

Code that filters out empty-looking thinking blocks can cause this: skipping just some of them creates a gap, while skipping all of them loses that reasoning. Any omission has a cost, because Claude no longer has the reasoning you left out. After you have removed a block, keep it out of later Claude API requests.